Dana, a paralegal whose firm uses a Claude Team plan, gives a thumbs down whenever a draft misses the mark. She assumed these ratings were a way of messaging her office manager, and she wonders who they are really meant for.

The thumbs up / thumbs down feedback that members of a Claude Team or Enterprise organization submit is feedback to Anthropic, the company that makes Claude. Her firm's role is in deciding whether members can send it: the organization's Primary Owner or an Owner manages that ability through a setting called "Rate chats", which is changed with a toggle for the organization. If Dana has a view on whether her colleagues should be able to rate chats, the Primary Owner or an Owner is the person to talk to.